**Narrowing which events trigger an Agent SDK hook**

A hook callback in the Claude Agent SDK often needs to run for only some occurrences of an agent event: one tool, say, or one kind of notification. That filtering is done by a string pattern, and what the pattern is checked against varies by event. Tool events supply the tool's name, while the `Notification` event supplies its notification type. Anyone who has written matchers in Claude Code settings files already knows the rules, because the SDK applies identical ones. The pattern goes in the `matcher` field, available in Python and TypeScript, which stays `undefined` unless you set it.